**Catching a bad config before it ships**

Kwame's pipeline tests changes to `gateway.yaml` by starting a throwaway Postgres container and booting the Claude apps gateway to see whether it crashes. The job is slow, and he only wants to know whether the file and its managed policies are acceptable.

The gateway has a check built for CI and pre-deployment use. Add `--check config` to the command:

```bash
claude gateway --config gateway.yaml --check config
```

The flag requires Claude Code v2.1.334 or later. The check runs without a database, so Kwame can remove the container from the job.

The job must still supply the file's secret references. Every `${VAR}` reference, which resolves to an environment variable, needs that variable set. Every `${file:/path}` reference, which resolves to a file's contents, needs that file provided.